A firmware engineer keeps his code in Jujutsu rather than Git, and a colleague on another project uses Sapling. Both noticed the same annoyance in Claude Code: searches turned up matches from their version control tool's internal files, and filename suggestions offered paths they would never edit.

The fix is to run Claude Code 2.1.86 or later. That release, dated March 27, 2026, added `.jj` and `.sl` to Claude Code's VCS (version control system) directory exclusion lists. The `.jj` directory holds Jujutsu metadata and `.sl` holds Sapling metadata. With both on the lists, the Grep tool and file autocomplete no longer descend into them. Either engineer can confirm the installed version with this command:

```bash
claude --version
```